Embedding a Zoom meeting raises several planning questions. A team has to select the Meeting SDK and route to the right platform, plan how join and auth will be implemented, and design meeting creation together with the join flow. It also has to weigh web against native platform considerations and decide where the boundary between Meeting SDK and Video SDK falls. Those five areas make up the stated coverage of `/build-zoom-meeting-app`, a skill in the Zoom plugin for Claude found in anthropics/knowledge-work-plugins.